**One integration or several for a family of apps?**

*We publish around twenty apps under one Apple team. Is it fine to register them all together for App Attest with Claude?*

They fit. A Claude Console app integration, which registers apps that authenticate with `.appAttest` in Claude for Foundation Models (a Swift package in beta for OS 27), takes one Apple Developer Team ID entry and up to 32 bundle IDs.

Think about revocation before grouping them. Revoking an integration is permanent and applies to every bundle ID in it at once. If one of the twenty apps were compromised and you revoked the shared integration, all twenty would lose access to Claude until you created a new integration and updated them with its client ID.